**Q: I've been burned by code generators before. If I hand-patch a command in the `ant` CLI, the next regeneration simply wipes out my work, right?**

No, your patch survives. In anthropics/anthropic-cli, the repository for the `ant` Claude Platform CLI, most of the command code is generated from the API spec, and the CONTRIBUTING.md file says modifications to that generated code are persisted between generations. It does carry a warning: a manual patch and a later change from the generator may collide and produce merge conflicts. So the risk of editing generated code in this repository is a possible conflict with generator output, while the edit itself is kept.